**Q: I assumed that reopening the stream replays a Claude Managed Agents session from the start. What's the right catch-up order in Python for a session with async tools?**

The stream sends only new events, so earlier ones come from the history. On every connection, open the stream first, then list the history and keep only events that have `processed_at`. Make one pass over that history to record which calls already have results (`note_result` below). Then feed history and stream, chained, to your handler, which skips event IDs already in a `seen` set and returns True when the turn is over.

```python
with client.beta.sessions.events.stream(session.id) as stream:
    history = [e for e in client.beta.sessions.events.list(session.id) if e.processed_at]
    for event in history:
        note_result(event)
    if any(handle(event) for event in itertools.chain(history, stream)):
        return
```

Noting results first lets the handler skip calls that were already answered.